Building a school timetable means many tool calls, and an agent on Claude Opus 5 needs two things along the way: a nudge about room clashes that lasts a single step, and harder thinking once the final constraints arrive. The developer enabled one beta and expected both.

On the Claude API these are separate betas, each extending `role: "system"` messages placed inside `messages`:

```json
// mid-conversation-system-clear-at-2026-08-21
{"role": "system", "content": "Check for room clashes.", "clear_at": "next_user_message"}

// mid-conversation-output-config-2026-07-01
{"role": "system", "content": [], "output_config": {"effort": ...}}
```

The first creates a turn-scoped reminder that renders for one turn and then stays in the transcript cleared. It covers the same models and platforms as mid-conversation system messages, which themselves need no beta header. The second changes effort for later turns and has its own model list, which includes Claude Opus 5, with platform-dependent support. This agent needs both betas.